Suppose an Agent Skill, a set of instructions that Claude reads from `SKILL.md`, needs Claude to open issues and to look up table schemas through MCP (Model Context Protocol) servers. The issue tool is called `create_issue` and lives on the server named `GitHub`. The schema tool is called `bigquery_schema` and lives on the server named `BigQuery`. Joining each server to its tool with a colon gives the names that the Skill should use, `GitHub:create_issue` and `BigQuery:bigquery_schema`:

```markdown
Use the GitHub:create_issue tool to create issues.
Use the BigQuery:bigquery_schema tool to retrieve table schemas.
```